Night-shift supervisors at a warehouse use an assistant built with Claude on Google Cloud's Vertex AI. They have picked up a habit of starting messages with "it's 2:40 a.m. on the 9th" before asking about anything time-related, because otherwise the assistant does not know the moment they are writing.

Their developer can remove that habit with the first tool from the reminder project in the Claude Academy course "Claude with Google Cloud's Vertex AI". A custom tool is an ability that the developer builds and Claude can call, and the "get the current date time" tool gives Claude both the current date and the exact time. It exists because Claude without tools might know the date but not the exact time, so it cannot say when "now" actually is. The course builds this tool first, as the introduction to how tool calling works.